ABC Legal took a detour before adopting Claude Managed Agents. It spent real time building scheduled tasks and local routines, largely because the product had only just launched in beta. CTO Brandon Fuller's advice, as of Anthropic's August 17, 2026 story, is to go straight to Managed Agents. He also tells others to expect the git hurdle rather than the AI hurdle: the hard part was getting business users comfortable with cloning a repo, Git and pull requests. He would like the tooling itself to make that easier.